**Why Claude Opus 5.5 drops a Sonnet or Haiku block after an edit**

Suppose a harness on the Claude API starts a conversation on Claude Sonnet 5.5 or Claude Haiku 5.5, changes the first user message, and sends the history to Claude Opus 5.5. The earlier thinking block is dropped with `prefix_binding_mismatch`, while an unedited history yields an empty findings list, `[]` (both observed 2026-10-14). Opus 5.5 can read those blocks, and a reading model also tests whether the content ahead of each block still matches what it was at creation. That test is the preserved-thinking prefix check, applied whichever model wrote the readable block.